**The skill `name` rule across an agent and its subagents**

`name` identifies a skill, and self-hosted Claude Managed Agents 0.20.0 requires that it be unique across an agent and its subagents. If two different skills in that group share one `name`, you can't create a session. Release 0.18.0 accepted such requests, so review your agents before upgrading. The fix is to remove one of the two skills or to rename it.